# Briefing: the Agent Skills ecosystem

**Subject.** Agent Skills are folders of instructions, scripts and reference files that AI agents discover and load on demand. This briefing summarizes Anthropic's account of who builds them and how they are changing.

**Scale.** Anthropic reports that, as of September 2026, 1 million skills had been published and nearly 280 million installed.

**Types.** Anthropic has seen three major types of skills so far.

- *Foundational skills* supply core capabilities for documents, spreadsheets and presentations, and examples can be explored in Anthropic's public repository.
- *Partner skills* come from companies that want their services to be accessible to agents, among them K-Dense, Browserbase and Notion.
- *Enterprise skills* are proprietary. Organizations use them to encode internal workflows, compliance requirements and institutional knowledge.

**Trends.** Three developments stood out to Anthropic as adoption grew. Skills were becoming more complex. They were working alongside MCP, whose servers connect agents to external tools and data. People who are not developers were building them.

**The complexity trend in detail.** Early skills amounted to simple documentation references. Anthropic then began to see multi-step workflows that combine data retrieval, complex calculations and formatted output across several tools. Its three examples span the range:

| Level | Example | Length | Content |
|---|---|---|---|
| Simple | "Status report writer" | ~100 lines | Templates and formatting |
| Intermediate | "Financial model builder" | ~800 lines | Data retrieval, Excel modeling with Python |
| Complex | "RNA sequencing pipeline" | 2,500+ lines | Coordinates HISAT2, StringTie, DESeq2 analysis |